"Think less" prompt lines have lost much of their use on Claude Fable 5.2. A sentence like "answer directly without deliberating" was usually followed by Claude Fable 5.1, but Claude Fable 5.2 goes on thinking at `medium` effort and above even when the prompt contains it. Delete such lines when migrating. The effort level, which sets how much Claude Fable 5.2 thinks, is what to lower instead.